"Session Basics (Copy/Paste)" is the second step of the Video SDK triage intake in the Zoom plugin for Claude. It collects the `topic` / `sessionName`, the `userName`, and the `password` / `sessionPasscode` if one is used. It also asks for the SDK version, plus the UI Toolkit version when that applies. One field comes with a condition: the `topic` / `sessionName` must match exactly across everyone joining the Zoom Video SDK session.